Before a planning meeting, the lead developer of a museum audio-guide app is asked whether Claude can go back over old visitor conversations and tidy what the guide agent remembers, and where that capability can be used today.

The answer is dreams. A dream takes an existing memory store and past session transcripts, then produces a new, reorganized memory store while leaving the input untouched. Dreams are offered on the Claude API through the Managed Agents API, the same API that holds the agent's sessions.

Two conditions belong in the plan. First, the status is research preview, and access is requested at https://claude.com/form/claude-managed-agents. Second, only select models are supported, among them Claude Opus 5.6, Claude Sonnet 5.6 and Claude Haiku 5.5, so the model chosen for the job needs to be checked against the supported list.